**Putting a file and a question in one message**

*Hi all, still finding my way around Rust. I've uploaded a report with the Claude Files API and I'd like to ask Claude to summarize it. Do the file and my question go together somehow? I'm unsure how to mix two kinds of content in one array.*

They go in a single user message. With the Anthropic Rust SDK, you pass `MessageParam::user` an array holding a file block and a text block:

```rust
use anthropic::types::messages::{ContentBlockParam, DocumentBlockParam};

let question = MessageParam::user([
    DocumentBlockParam::from_file_id(&file.id).into(),
    ContentBlockParam::text("Summarize this report."),
]);
```

The file block is converted with `.into()` so that it can sit beside the text block, which comes from `ContentBlockParam::text` with no conversion. `file` is the object your upload call returned.